Six months after connecting an AWS key to Claude, the team behind a film-festival scheduling tool wants to tighten it. The key should serve only the production workspace and not the experimental ones, so the policy has to be rewritten while the key is in service.

Both parts of this plan are covered by customer-managed encryption keys (CMEK) with AWS KMS. The standard key policy has three statements, `AccountRootAdmin`, `AllowAnthropicCMEKCrypto` and `AllowAnthropicCMEKDescribe`, and it can be adapted. Listing the compartment IDs of specific workspaces limits the key to those workspaces.

The second part carries a warning. Their key already protects Claude data, and replacing the policy on such a key requires adding one more statement. The team looks up that statement in Anthropic's CMEK documentation before saving anything, and keeps the `kms:EncryptionContext:anthropic:org_uuid` condition, since verification fails without it.